**Why a context-size chart dips when nothing was cleared or compacted**

A per-turn chart of an agent's context can drop suddenly even though no compaction or tool-result clearing happened. The cause can be caching: tokens read from or written to the cache are reported in separate fields of the Claude API `usage` object. Measuring the whole context means adding the uncached, cache-read and cache-created counts and substituting 0 for any that are absent. Those three fields are `input_tokens`, `cache_read_input_tokens` and `cache_creation_input_tokens`.

```python
# Python SDK
usage = response.usage
cache_read = getattr(usage, "cache_read_input_tokens", None) or 0
cache_created = getattr(usage, "cache_creation_input_tokens", None) or 0
total_context = usage.input_tokens + cache_read + cache_created
```